# Flashcards: platforms, processors and ZDR requests for Claude

**Card 1. On which platforms is Anthropic the data processor?**
There are four: the Claude API (`api.anthropic.com`), Claude Platform on AWS, Claude Models on Google Cloud (Anthropic managed) and Claude in Microsoft Foundry.

**Card 2. And where is it someone else?**
The cloud provider is the processor on Amazon Bedrock and on Claude Models on Google Cloud (Google managed). Equivalent controls are described in those platforms' own retention and compliance documentation.

**Card 3. Name the data handling arrangements Anthropic offers for the Claude API.**
They are legacy zero data retention (Legacy ZDR), HIPAA readiness and Enterprise Frontier Safeguards (EFS ZDR, in beta). A feature eligibility table records which API features each one covers.

**Card 4. What describes retention outside those arrangements?**
Anthropic's commercial data retention policy and consumer data retention policy do, both on privacy.claude.com.

**Card 5. A Claude API customer wants zero data retention (ZDR). Who is the contact?**
The Anthropic sales team handles it, at claude.com/contact-sales.

**Card 6. Same request, but on Claude Platform on AWS or Claude Models on Google Cloud (Anthropic managed)?**
The customer goes to their Anthropic account representative.

**Card 7. Same request on Claude in Microsoft Foundry?**
Foundry has dedicated Legacy ZDR guidance, which also explains where ZDR is enabled on that platform.

**Card 8. An account has ZDR on one organization and creates another. Is the new one covered?**
No. On the Claude API, Claude Platform on AWS and Claude Models on Google Cloud (Anthropic managed), each new organization needs the Anthropic account team to enable ZDR for it.